**Q: How do I page through beta files in the Anthropic TypeScript SDK now? My `after_id` and `has_more` logic broke after an upgrade.**

Pagination for `client.beta.files.list()` changed in version 0.122.0 (2026-08-27). The method began returning a `BetaFileMetadataPageCursor`, which is a `PageCursor<BetaFileMetadata>` with `data` and `next_page`, and `FileListParams` began paginating with `page` and `ids`. These replaced `BetaFileMetadataPage` (with `data`, `has_more`, `first_id` and `last_id`) and the `before_id` / `after_id` parameters, so manual paging code needs a rewrite.

Auto-pagination with `for await` was unchanged, so a loop like this one works as before:

```ts
for await (const file of client.beta.files.list()) {
  console.log(file);
}
```